`credential_read_only` is an error code of the Claude API's beta Delete Bundle Credential endpoint, which deletes a credential from a Claude Tag Bundle. It comes with HTTP status 400 and appears as the value of `error.details.error_code` in the response body. The code means that the credential is read-only: changes to it are made in claude.ai.